**Design note: logging thinking that fails the prefix check without an error**

*Problem.* Our service calls Claude Sonnet 5.5 through the Claude API and sends earlier thinking blocks back on each turn. The API's prefix check compares the `system`, `tools`, and messages before each block with what was there when Claude produced it. We leave `prefix_mismatch_behavior` unset, so the result of a failure depends on the model. On Claude Sonnet 5.5 it can be a 400 error or no error. With no error, the failing blocks reach the model and are billed as input.

*Decision.* Production requests will carry the beta header `thinking-binding-controls-2026-08-01`, keep `thinking.block_binding.prefix_mismatch_behavior` unset, and log the `input_transformations` array from every response.

*Effect on requests.* That header makes the setting available and adds the array to responses. What the model receives stays the same, so the logging observes traffic without altering it.

*What we log.* Every thinking block that failed the check and still reached Claude has a separate entry:

```json
{
  "input_transformations": [
    {
      "type": "thinking_mismatch_allowed",
      "path": "messages.1.content.0",
      "reason": "prefix_binding_mismatch"
    }
  ]
}
```

Three such blocks in one request produce three entries. We filter on the type `thinking_mismatch_allowed` and keep `path` and `reason` beside it.

*What stays.* The handler for the 400 error remains, because a failing request to this model can still be rejected. The log covers only the case in which the request succeeds.